Filling in the publication file for his containerized Model Context Protocol (MCP) server, Kofi typed just `app` as the image name, the way he refers to it on his laptop. A reviewer on his team flagged the line as incomplete.

In an MCP Registry `server.json` (the registry is currently in preview), a Docker/OCI package is declared with `"registryType": "oci"`, and its `identifier` follows the format `registry/namespace/repository:tag`. The container registry's host comes first, then the namespace, the repository and the tag. Valid examples:

```text
docker.io/user/app:1.0.0
ghcr.io/user/app:1.0.0
quay.io/myorg/my-mcp-server:1.0.0
```

Kofi's image is on GitHub Container Registry, so he follows the second form with his own namespace and repository name. The tag can also be specified as a digest, which gives him a second way to fill in the final part of the reference.